**Troubleshooting OpenTelemetry traces for Claude API calls in PHP**

These checks cover PHP applications that trace Claude API calls with OpenTelemetry, where a span is a timed record of one operation and a tracer provider creates spans.

**Early SDK calls are missing from the trace.** Look at startup order. With the Anthropic PHP SDK (`Anthropic\Client`), registration of the tracer provider must come ahead of the first call that should be traced.

**One client never produces spans.** Search for its constructor. `new Client(openTelemetry: false)` switches spans off for that particular client.

**OpenTelemetry was assembled in code and no propagator is set.** A propagator carries trace context across a request. OpenTelemetry for PHP does not register one when you build it in code, so add it to the `Sdk::builder()` chain, where `$tracerProvider` is your provider:

```php
use OpenTelemetry\API\Trace\Propagation\TraceContextPropagator;
use OpenTelemetry\SDK\Sdk;

Sdk::builder()
    ->setTracerProvider($tracerProvider)
    ->setPropagator(TraceContextPropagator::getInstance())
    ->buildAndRegisterGlobal();
```

**The Claude API span is not part of your trace, and you use the SDK.** Confirm that the SDK call runs inside a span of your own. That placement gives the intended hierarchy, with your span as the parent of the SDK span and the SDK span as the parent of the API span.

**The Claude API span is not part of your trace, and you use raw HTTP or another client.** Without the Anthropic SDK, your code writes the active span's trace context into the outgoing request headers:

```php
TraceContextPropagator::getInstance()->inject($headers);
```